Staging works and production is refused: that is the state of a crossword-clue checker on release day. Both deployments trade a SPIRE-issued identity token (a JWT-SVID) for Claude API access through Workload Identity Federation, and the developer wants to tell the two outcomes apart and learn why one is denied.

A successful exchange returns an `access_token` that starts with `sk-ant-oat01-`. A failed exchange can come back as a `401` response of type `authentication_error` with the message `Authentication failed`. That response is opaque, so rereading it will not reveal the cause.

The deny reason is recorded in the Claude Console, on the authentication history page at `platform.claude.com/keys/workload-identity?tab=history`. The developer opens that page first. On the SPIRE side, the most common cause is that SPIRE Server's `jwt_issuer` setting differs from the URL registered as the federation issuer.